**An engineer ran `terraform destroy` by mistake. What was lost?**

Nothing, provided the command had no `-target`. In the Terraform setup that creates an Amazon S3 bucket as customer-owned storage for Enterprise Frontier Safeguards (EFS, in beta), such a run ends in failure without destroying anything. To remove only Anthropic's IAM roles, use the removal command in the Terraform file's header instead. The failure comes from `prevent_destroy`, which guards the bucket policy, the bucket's settings, the bucket and the key.